**One acceptance, two ways to take over human review**

Anthropic runs automated safety monitoring on both Enterprise Frontier Safeguards (EFS) and Anthropic-managed storage. The flagged cases that it finds are called Safety Cases, and someone has to review them. On Claude Platform, who does so depends on how a workspace is set up.

EFS, a beta Zero Data Retention offering for eligible organizations, settles the question in advance. Anthropic Human Review is always off. Anthropic sends the Safety Cases, and review is the organization's work in three parts: receiving a case, investigating it and responding to it.

Anthropic-managed storage, the default, leaves room for a choice through Enterprise Data Controls. An organization obtains these controls with the same step that grants EFS, namely accepting the EFS and Enterprise Data Controls terms. For Anthropic-managed storage, they offer two options:

- Turn off Anthropic Human Review, so that review rests with the organization's team instead of a small, specialized team at Anthropic.
- Encrypt with a customer-managed key in place of an Anthropic-managed key.

Access Transparency is tied to both options, and using just one of them can turn it on. An organization that only brings its own key can therefore reach it, and so can one that only turns off Anthropic Human Review.

Neither option puts a workspace on EFS. Anthropic still stores encrypted copies of prompts and responses for a workspace on Anthropic-managed storage, whereas EFS requires the organization's own bucket. Accepting the terms gives EFS access only to organizations that don't process protected health information, with or without a Business Associate Agreement.